Aiko is building a small status display for her research lab and has room for only ten Claude Managed Agents deployments. A colleague doing an inventory needs the opposite: every deployment, with no cap on the count.

Both use the `anthropic_beta_deployments` data source from the Anthropic Terraform provider, currently a public beta. Its optional `max_items` argument is a Number that sets the maximum number of items to fetch. When it is unset or set to 0, all items are fetched.

```hcl
data "anthropic_beta_deployments" "display" {
  max_items = 10
}

data "anthropic_beta_deployments" "inventory" {
  max_items = 0
}
```

Aiko's block fetches at most ten deployments. Her colleague could drop the `max_items` line entirely and get the same result as 0, because a value of 0 means no limit here, not an empty list.